**Covering a new tunnel hostname with TLS**

Before applying a new route to a running MCP tunnel in Claude Enterprise, check that the proxy's certificate covers the hostname the route creates, for example `auth.abc123.tunnel.anthropic.com`. If the certificate isn't a wildcard, renew it with one that includes this hostname in addition to those it already covers. The hostname is already covered when the proxy's server certificate is a wildcard certificate, like the one that the setup component provides.